**Lab exercise: one summarize function, two kinds of input**

*Task.* Using the Anthropic PHP SDK (0.43.0 or later, with no beta header), write a function that uploads text to the Claude Files API and asks `claude-opus-5-6` for a summary. It must work for a file on disk and for a string built at run time.

*Hint.* Both inputs can become the same type. `Anthropic\Core\FileParam` is the wrapper that the `file:` argument accepts, and it has one builder for each case.

*Solution.*

```php
use Anthropic\Core\FileParam;

function summarize($client, FileParam $upload)
{
    $file = $client->files->upload(file: $upload);

    return $client->messages->create(
        model: 'claude-opus-5-6',
        maxTokens: 1024,
        messages: [['role' => 'user', 'content' => [
            ['type' => 'document', 'source' => ['type' => 'file', 'fileID' => $file->id]],
            ['type' => 'text', 'text' => 'Summarize this document.'],
        ]]],
    );
}

$a = summarize($client, FileParam::fromResource(fopen('upload_me.txt', 'r'), contentType: 'text/plain'));
$b = summarize($client, FileParam::fromString($content, 'name.txt', contentType: 'text/plain'));
```

*Discussion.* The function body follows the two-step pattern of the Files API: upload first, then point to the result by `$file->id` in `$client->messages->create()`. The user turn places the `document` block ahead of the `text` block that carries the instruction.

The callers differ only in how they build the parameter. `fromResource` takes an opened file. `fromString` takes content already in memory, and its second argument, `'name.txt'`, supplies the file name.

Typing the parameter as `FileParam` also keeps out a plain path string. `upload()` would accept one and store the path text as the file's contents.